**Which IDs go in the URL for a Claude Tag Bundle Domain update?**

Two of them, and their prefixes tell them apart. The beta Update Bundle Domain endpoint of the Claude API, which changes one network rule of a Bundle, has these path parameters:

- `bundle_id` is the identifier of the Bundle, and it starts with `capp_`.
- `domain_id` is the identifier of the Bundle Domain (the rule itself), and it starts with `apr_`.

Both are strings. The Bundle comes first in the path and the rule second, so a filled-in request line looks like this:

```
POST /v1/organizations/claude_tag/bundles/capp_011CZkZjLP1cWxj5EtMmdgbq/domains/apr_01SvpyRQK3nN6eH9uhRA7n1q
```

Note that `domain_id` is the `apr_` identifier of the rule and not a hostname such as `example.com`.